A `computer_toolset_20260801` entry in the `tools` array of the Claude Messages API has exactly three fields: `type`, `configs` and `cache_control`. The options `display_number` and `enable_zoom` are single-tool options and are not fields of this toolset entry. Zoom on the computer toolset is managed with `configs.zoom.enabled` instead, as in this entry:

```json
{"type": "computer_toolset_20260801", "configs": {"zoom": {"enabled": true}}}
```